Kwame manages the Claude app for a bank's design team. He wrote the setting for slower updates into the device profile that points to his configuration server, but the Macs kept taking every new release.

Placement matters for Claude Desktop's `releaseChannel` key. With a bootstrap server, the server should return the key, because its response replaces the value in the profile that sets `bootstrapUrl`. Kwame needs to return `releaseChannel` with the value `staggered` from that server.

One case takes priority. If a device has a mobile device management (MDM) profile that sets only app-behavior keys, `releaseChannel` goes in that profile, even if the device also has a bootstrap server or the admin console. A key set only where the device doesn't read it leaves the device on the default, `stable`, and setting `staggered` later doesn't roll it back.